During code review, Hiro notices that a colleague hardened the HTTP client that sends event notifications, but the small "are you expecting us?" request sent to new callback addresses uses a default client that follows redirects and copies the reply text into error messages.

That breaks the rules of the MCP Events extension (SEP-3415, created 2026-10-05, status Final). The webhook verification POST, which carries a challenge nonce for the endpoint to echo, MUST travel the same path as deliveries, hardened against SSRF (server-side request forgery). The resolved IP is validated at delivery time, and redirects are not followed. The POST SHOULD also be rate-limited per destination host.

The error handling has to change as well. Verification failures surface only through the `lastError` category `challenge_failed`, a server-generated string in the subscription's `deliveryStatus`, and never through raw responses from the endpoint.